groundcover is a plugin listed in the Claude plugin marketplace on claude.com. Its listing gives it two jobs. The first is investigating production issues with authorized groundcover observability data. The second is composing advanced queries in gcQL, which is what groundcover's read-only public query tools accept. The listing states the purpose in one sentence: "Investigate production issues with authorized groundcover observability data and compose advanced gcQL queries." The page at claude.com/marketplace/plugins/groundcover offers an "Add to Claude" link.